`--log-format` selects the log output format of the `ant` CLI worker, which serves self-hosted environments in Claude Managed Agents (beta). If you leave the flag out, the format is `text`. Set it to `json` when the worker's logs are meant for structured log ingestion, as in this command that polls the environment's queue:

```bash
ant beta:worker poll --log-format json
```